Priya maintains a Python service that calls Claude, and her dependency bot has opened a pull request that moves the Anthropic Python SDK (anthropic-sdk-python) from 1.17.0 to 2.0.0. She normally merges these bumps without reading them, but the first digit changed this time and she wants to know why.

Version 2.0.0, released on 2026-10-21, added support for the new API version 2026-10-21, and that change was listed as a breaking change. The release came directly after 1.17.0 and was the jump from major version 1 to major version 2. Priya should treat this pull request as an upgrade that can break existing code and test her service against 2.0.0 before merging. If her team wants the SDK's support for API version 2026-10-21, 2.0.0 is the release that introduced it.